Certified queries are a beta feature of Claude Data, Anthropic's product formerly known as Claude Dashboards. An organization's data team can certify the queries that everyone should use. Any chart built on one of those queries then carries a certified badge. Anthropic's changelog announced certified queries in beta at the same time that Claude Data itself became generally available.